A meeting-notes web app in Ruby shows a spinner until Claude's whole summary is ready. The developer wants to react while the response is still arriving, and first wants to see what kinds of pieces come across the wire.

Streaming fits here. The Anthropic Ruby SDK (Ruby 3.2.0+) streams responses using Server-Sent Events (SSE). Calling `messages.stream` with `max_tokens`, `messages`, and `model` returns a stream, and `each` walks through its events one at a time.

```ruby
anthropic = Anthropic::Client.new
stream = anthropic.messages.stream(
  max_tokens: 1024,
  messages: [{role: "user", content: "Summarize: we agreed to ship on Friday."}],
  model: Anthropic::Model::CLAUDE_OPUS_5_6
)

stream.each do |message|
  puts(message.type)
end
```

Printing `message.type` lists the type of every streamed event, which shows the developer what the app can respond to in place of the spinner.